Before leaving for the night, astronomer Callum wants to close his terminal windows without cutting Claude off from the observatory's Linux machine. His colleague Dana has the same wish for her Mac.

Both machines connect to Claude Science with remote control, which starts from a command run in a terminal and links the machine over HTTPS. What happens after the terminal closes depends on the platform.

On Linux, setup asks whether to keep it running. Callum answers yes, and his machine stays connected once the terminal is closed.

A Mac works differently, and so does WSL on a Windows PC. Dana has to leave the terminal open to stay connected, and after a restart she runs the command again. A teammate connecting through WSL follows the same two rules as Dana.